# How to turn on SSH remote sessions in Claude Desktop on third-party (3P)

These steps let users run the Claude Code engine of a Code session on an SSH host while they work in Claude Desktop. Devices need Claude Desktop 1.40609.0 or later. Until hosts are allowed, the environment picker in Code lists no SSH host, and connecting to a saved host is refused. The default is off because the feature sends your inference credential to the hosts, unless it is one that stays on the device.

1. **Check the credential.** Confirm that your kind of inference credential works on a remote host, and review who on the host can get it.
2. **Prepare hosts and devices.** Each host needs, among other requirements, its own network route to your inference endpoint. Devices need the OpenSSH client, and Windows devices have further requirements.
3. **Allow the hosts.** Set `sshHostAllowlist` in the managed configuration, and name only hosts that you trust. In the in-app configuration window, the key shows under **Code surface** while Code is enabled.

On Linux, add the key next to your other settings in `/etc/claude-desktop/managed-settings.json`. This value enables one domain:

```json
{
  "sshHostAllowlist": ["*.dev.example.com"]
}
```

Other delivery methods take a different shape:

| Delivery | How to write the key |
| - | - |
| `.mobileconfig` | The array as a JSON string |
| Registry policy | The array as a JSON string |
| Bootstrap response | Inside the `codeSurface` object |

4. **Start a session.** On a device that has received the new configuration, quit Claude Desktop and reopen it. Open the environment picker in Code, then choose an SSH host, or add one with its address, port and an identity file.